**We route traffic across several Claude models. Can I use one multiplier for cached-token reads?**

No, you need three. A prompt cache read is priced as a percentage of the model's base input price, and the percentage depends on the model:

- **2.5%:** Claude Fable 5.2, Claude Mythos 5.2, Claude Fable 5.1, Claude Mythos 5.1
- **5%:** Claude Opus 5.6, Claude Opus 5.5, Claude Sonnet 5.6, Claude Sonnet 5.5
- **10%:** other models

Apply the percentage to each model's own input rate. Claude Fable 5.2 has $8 / MTok input, so a read is $0.20 / MTok. Claude Opus 5.6 at $4 input and 5% also lands on $0.20, and Claude Sonnet 5.6 at $2 input comes to $0.10.